**`tab_opened` and failed browser calls (Claude Messages API)**

`tab_opened`, the `state_changes` entry that reports a newly created tab in a `browser_state` block, is never deferred. A `browser_state` block is allowed only on a non-error `tool_result` that answers a browser toolset member `tool_use`. If a call fails after opening a tab, that tab gets no `tab_opened` entry in a later result. It simply shows up in the `tabs` inventory of the next result, which lists all tabs open in the browser.